**Q: Deploying the Chat SDK × Managed Agents quickstart to a non-Node runtime. Any requirement on when secrets get loaded?**

A: There is one: secrets must already be in `process.env` before imports run. The Anthropic client in `src/managed-agents.ts` reads `process.env` at module scope, meaning at the moment the file is imported rather than when a request is handled. On a non-Node runtime, meet this requirement by enabling the platform's Node-compat env shim. The values that a deployed host needs are `ANTHROPIC_API_KEY`, `CLAUDE_AGENT_ID` and `CLAUDE_ENVIRONMENT_ID`, set as env vars or secrets on the platform.